**Writing a ticket for the EFS rollout on Google Cloud. What are the phases and the blockers?**

Break the work for Enterprise Frontier Safeguards (EFS), in beta on Claude Models on Google Cloud (Anthropic managed), into three phases:

1. Add cloud resources, meaning your storage bucket and encryption key.
2. Turn on EFS for a workspace.
3. Check the setup.

List two blockers ahead of them. You need `roles/claude.admin` on the Google Cloud project whose organization will use EFS, and the organization needs access to EFS. Flag the second one for review, since getting access can change settings that you can't change back. If you plan to use your own key, add a third blocker: customer-managed keys turned on for the organization.